# Decision guide: pointing `ant` at Google Cloud, AWS or Foundry

`ant`, the Claude Platform CLI, can send requests through several cloud platforms. Pick the setup that matches where your workspace or resource lives.

**Your workspace is on Claude Models on Google Cloud (Anthropic managed).** Run `gcloud auth application-default login`, then export `ANTHROPIC_GOOGLE_CLOUD_PROJECT` and `ANTHROPIC_GOOGLE_CLOUD_WORKSPACE_ID`, whose value is a `wrkspc_...` ID. Traffic uses the Google Cloud gateway, and the CLI refreshes the Google access token for you.

**Your workspace is on Claude Platform on AWS.** Set `AWS_REGION` and `ANTHROPIC_AWS_WORKSPACE_ID`, or pass `--aws-region` and `--aws-workspace-id`. Requests pass through the Claude Platform on AWS gateway, signed with whatever the AWS default credential chain finds, such as `AWS_PROFILE`, environment keys or an IAM role. The region default comes from `AWS_REGION` first and `AWS_DEFAULT_REGION` second.

**You have a resource in Claude in Microsoft Foundry.** Set `ANTHROPIC_FOUNDRY_RESOURCE` (or `--foundry-resource`) along with `ANTHROPIC_FOUNDRY_API_KEY`, a key from the Foundry portal. Give `--model` your deployment's name, which is the model ID by default.

**You need `ant beta:worker`.** None of the three setups above will do, since that command is unsupported on Google Cloud, on AWS and on Foundry.

**You keep several setups in one shell.** `ANTHROPIC_API_KEY`, an auth token or a profile named with `--profile` beats all three clouds. After that, Google Cloud beats AWS, and AWS beats Foundry. Run `ant auth status` to confirm which one is active.